**I heard Claude Code at Pendo isn't just for developers. Is that right?**

Yes. Zain Lakhani, Chief AI Officer at the product analytics company Pendo, said in Anthropic's customer Q&A that all of Pendo's engineers are on Claude Code, and then added, "But it goes well beyond engineering." Access is handled through a virtual desktop: Pendo set things up so that everyone can code inside Claude Code that way. By Lakhani's description, then, the engineering team uses Claude Code in full, and the rest of Pendo's employees have a route into it through the virtual desktop.